**Q: As a bookkeeper, I want to know the math. Which metrics does business-pulse calculate, and how?**

Step 2 of the business-pulse skill in Anthropic's small-business plugin computes three metrics:

- **AR aging** (accounts receivable aging) groups open QuickBooks invoices by days since the due date, in the buckets 0–30, 31–60 and 61+.
- **Pipeline coverage** is the HubSpot weighted pipeline divided by the monthly revenue target.
- **Revenue trend** compares this month's QuickBooks revenue with the prior month, or compares 7 days of PayPal/Square sales with the prior 7 days.

The red, yellow and green cutoffs that the skill uses are kept in `reference/thresholds.md`.